The `admin` role can't go to everyone in self-hosted Claude Managed Agents 0.20.0. The release doesn't start if `default_role` or a group pattern such as `*` grants it to all callers. Give `admin` only to named groups, and expect callers with a lower role to see only what they created. The sample server API key, `<pick-a-strong-server-api-key>`, also blocks startup. It is publicly known and must be replaced.